The counter assistant at a car-rental branch chats with staff without trouble, yet every attempt to tell it mid-shift that no vans remain comes back with this validation error:

```
model_does_not_support_mid_conversation_system
```

The assistant runs on Claude Managed Agents with Claude Sonnet 5 as its primary model, and the update is a `system.message` event, the kind that appends system-level context during a session. The error says that the event was rejected because the primary model does not support it. Rewording the text about vans will not help, since the check concerns the model.

Claude Sonnet 5 is excluded, while Claude Sonnet 5.5 and later are supported, so an agent whose primary model is Claude Sonnet 5.5 accepts the event. Claude Opus 4.8 and later, Claude Haiku 5.5, and Claude Fable and Claude Mythos 5, 5.1 and 5.2 are the other supported choices.